Some environments for Claude in Slack are open to only certain members and are selected by an organization owner in claude.ai. Code can't reset such a stored environment to an inherited value: the Claude Tag API (beta, Claude Enterprise organizations only) responds with `400` to a request that clears it with `null`. An update that omits the environment keeps it as it is. The name for this kind of environment is a restricted runner pool.